**What is lost when a postponed SSH or WSL session is finally deleted**

Unsent messages and unsaved edits don't survive when Claude Desktop on third-party (3P) stops waiting on an idle remote Code session, which usually happens 37 days after the `codeSessionRetentionDays` period has passed. Background commands stop too if the SSH host is connected, because the app shuts down the session's Claude Code process before deleting. Where it has no way to end that process, the process may go on running on the host or inside the WSL distribution after the session is gone. The setting behind these deletions is `codeSessionRetentionIncludeSshAndWsl`, which needs version 18.19841.0 or later.